**I corrected my Claude API key in `.env` for self-hosted Claude Managed Agents and reran Compose, yet the `upstream` check still fails. Doesn't `.env` always win?**

It doesn't. When your shell sets `ANTHROPIC_API_KEY`, Docker Compose takes the shell's value over the one in `.env`, so your correction never reaches the server. The `upstream` check, part of the server's readiness answer, fails when the Claude API rejects the key that the server sends. Clear the shell variable and then bring the stack up again:

```bash
unset ANTHROPIC_API_KEY
docker compose up -d
```

Do this in the terminal reserved for `docker compose` commands. The terminal that you use for the `ant` CLI sets `ANTHROPIC_API_KEY` on purpose, to the server API key, so it's the wrong place to run Compose.